A contributor has a behavior change ready for `ext-apps`, a Model Context Protocol (MCP) extension, and plans to edit the published specification text directly, as maintainers could once do whenever they chose.

That route closed when SEP-3392 (Extension Lifecycle, created 2026-09-25) reached Final status. It classified `ext-apps` and `ext-auth` as Stable, and from Final they follow the Stable revision rules. Their existing published specifications keep their content, and their next revision is keyed to the next core protocol revision.

His change belongs in the extension's `draft/` directory, where proposals accumulate and implementers can see them. It takes effect in a new revision published together with, or after, a new core protocol revision released as Current. Extension Maintainer approval is sufficient for that revision. Editorial fixes that change no requirement on any implementation are the exception and may be made at any time.